A trainee support engineer was browsing the `anthropics/oncall-kit` repository on GitHub and found a chat thread in which staging ran three hours behind main. She wondered whether it recorded a real outage. It does not. The file, `test-fixtures/corpus/threads/INC-2029.md`, is an invented incident thread, and its heading says so:

```
# INC-2029 — 2026-05-09 (FICTIONAL — test fixture)
```

In the story, Sam Wu notices at 13:20 that his morning change isn't deployed and tags @ci-oncall. Dan Kovac finds the staging deploy pipeline stuck since 10:14, with nothing alerted. He kicks the stuck step, and at +49m reports that staging has caught up. A person spotted the problem because the made-up team had no alert on staging deploy lag. Kovac's note ends: "humans were the alarm today."